**`sandbox.credentials.preset`**

`sandbox.credentials.preset` is a key in Claude Code's managed settings that an administrator can set to `"none"` when a policy blocks a user's `allowRead`, the setting through which users let sandboxed commands read saved SSH and cloud logins. Claude Desktop v19.28495.1 (2026-12-15) gave administrators this option. Only if it is the first managed setting, `parentSettingsBehavior` must also be set to `"merge"` to keep Desktop's policy. On Windows, where people use WSL sessions, `disableWslSessions` must also be `false` in machine policy.